# Timeline of an Inference hooks breaker trip, annotated

A Claude Enterprise organization that uses Inference hooks has prompts, tool calls and (in beta) uploaded files held until its own AI security server returns an allow or deny verdict. The clock times below are illustrative. The intervals between them are the platform's real behavior.

**Before 14:00: failures build up.** The server begins failing. Sustained webhook failures attributable to it feed one circuit breaker, whether the failed check was for a prompt, a tool call or a file. An HTTP `413` reply is counted as a failure too.

**14:00: the trip.** Anthropic stops contacting the server for every kind of check. From here the organization's **Failure handling** setting decides each inspected request. This organization chose **Block the request**, so its users are blocked until the breaker resets. The Activity Feed receives a single activity for the trip, provided that the Compliance API is enabled, and no per-request Inference hooks activities follow while the breaker stays tripped.

**14:03: recovery checks start.** Three minutes after the trip, Anthropic begins sending a background test request, at most about once a minute. It is a prompt, and no user request is involved.

**14:03 to 14:20: no valid verdict.** The breaker stays tripped and the checks keep going. Nobody edits an Inference hooks setting, which matters: any change after the trip, a signing secret rotation included, would end the checks.

**14:21: reset.** The repaired server answers a test request with a valid verdict. Allow and deny both qualify. Enforcement resumes, and the Activity Feed shows nothing for it, since automatic recovery is not recorded in any mode.

An administrator could instead have reset the breaker by hand, turning **Enforce verdicts** back on once the server was fixed.